**I'm new to all this and don't really write code. A colleague told me that with the Plotly Cloud plugin I can just tell Claude what dashboard I want and get back a link. Did she have that right?**

She did, going by the plugin's listing in the Claude marketplace. Your part is to describe the dashboard or data app you want. The listing says Claude then takes three steps: it writes the code, deploys the app to Plotly Cloud, and returns a live URL. The apps it builds are Plotly Dash apps, which the listing describes as interactive data apps.

On speed, the listing's claim is that the URL is one "you can open and share in seconds."